**Is it possible to give the heartbeat of a self-hosted Claude Managed Agents server its own Postgres connection string?**

Yes, through `store.control_database_url`, or `CMA_STORE__CONTROL_DATABASE_URL` as an environment variable. It holds the connection string for the server's own upkeep connections, and the heartbeat is one of those. The setting therefore covers the upkeep connections as a group, not the heartbeat alone.

You don't have to set it. When it's absent, the upkeep connections use the value of `store.database_url`, the main PostgreSQL connection string. It applies only when `store.backend` is `postgres`.